Whether links in user messages count toward the URLs that the Claude Messages API web fetch tool may fetch is an all-or-nothing setting. There is no `only` or `except` list for this source; those list variants belong to the filters for tool results. The field that holds the choice is `url_sources.user_input` in the `web_fetch` tool definition. Pass `{"type": "all"}` to let URLs from user messages contribute, or `{"type": "none"}` to leave them out.

```json
{
  "type": "web_fetch_20260209",
  "name": "web_fetch",
  "url_sources": {
    "user_input": {"type": "all"}
  }
}
```